A medical biller disagrees with how a claim was paid and expects the usual result: months of waiting, then a form letter that explains nothing. Curative CEO Fred Turner says his company now handles such disputes differently, using teams of humans and agents.

"Claims dispute responses used to take about 90 days and now take under 30 minutes by email or fax," Turner said in Anthropic's November 10, 2026 article. In his account, most payers use a set of templates that are mail-merged together, which leaves providers deeply unsatisfied because the template usually doesn't explain what is going on.

A provider who emails or faxes a dispute to Curative gets, according to Turner, "a customized letter that explains the specifics of the individual claim, what's happening, and why."